# Comparing the "get" and "list" accounting tools in the FreshBooks connector for Claude

The FreshBooks connector, which lets Claude answer questions from a user's FreshBooks account, has a group of tools whose names start with the prefix `accounting__`. These tools divide into two kinds by the verb in the name: six use "get" and eight use "list".

| Subject | "get" tool | "list" tool |
|---|---|---|
| Clients | `accounting__get_client` | `accounting__list_clients` |
| Estimates | `accounting__get_estimate` | `accounting__list_estimates` |
| Expenses | `accounting__get_expense` | `accounting__list_expenses` |
| Invoices | `accounting__get_invoice` | `accounting__list_invoices` |
| Payments | `accounting__get_payment` | `accounting__list_payments` |
| Recurring templates | `accounting__get_recurring_template` | `accounting__list_recurring_templates` |
| Credits for a client | none listed | `accounting__list_credits_for_client` |
| Items and services | none listed | `accounting__list_item_and_services` |

Every "get" tool names its subject in the singular and has a "list" tool for the same subject in the plural. The two extra "list" tools, for a client's credits and for items and services, have no "get" counterpart on the marketplace listing, which accounts for the difference between six and eight. One spelling deserves attention: `accounting__list_item_and_services` has "item" in the singular and "services" in the plural.

Both verbs agree with how the listing describes the connector. It is read-only, meaning that it answers questions about the business and does not make changes on the user's behalf. The listing adds that the user's financial data stays exactly where it is.